Last week a general counsel described her company while setting up a different legal plugin. Now she is installing the legal-builder-hub plugin and hopes not to repeat herself.

Plugins in Anthropic's claude-for-legal repository share one company profile:

```
~/.claude/plugins/config/claude-for-legal/company-profile.md
```

The legal-builder-hub cold-start interview tells Claude to look for that file. If it exists, Claude reads it and shows a one-line confirmation: "You're [name], [practice setting], at [company], [industry], operating in [jurisdictions]. Right? (Or say 'update' to change the shared profile.)"

When she confirms, Claude skips the company questions and moves straight to those specific to this plugin. Should something have changed since last week, such as a new jurisdiction, she can say "update" to change the shared profile instead.